Virale, ChatPlace's content agent for Instagram creators, has a memory that accumulates real data over time from audience conversations, automation interactions and content performance. A creator can ask "research my audience, what are their main pain points?" and receive a structured breakdown by audience segment, derived from actual subscriber interactions rather than templates. Anthropic's ChatPlace case study notes that the longer the account is connected, the more precise the intelligence becomes.